**Tool Inventory: The Bloomberg Law Plugin for Claude**

Seventeen tools appear on the Claude marketplace listing for the Bloomberg Law plugin, and every name begins with `BLAW__docket_`. A docket is a court's record of a case and its filings. The listing gives the tools as one list of names; the groups below sort them by what those names indicate.

**Search (2 tools)**
- `BLAW__docket_search`
- `BLAW__docket_visualize_search_results`

**Retrieval (4 tools)**
- `BLAW__docket_get_entries`
- `BLAW__docket_get_filing`
- `BLAW__docket_get_metadata`
- `BLAW__docket_download_entry`

**Cost (2 tools)**
- `BLAW__docket_get_docket_cost`
- `BLAW__docket_get_pleading_cost`

**Outcome prediction (1 tool)**
- `BLAW__docket_get_outcome_prediction`

**Preview and execute (8 tools in 4 pairs)**
- `BLAW__docket_preview_alert_creation` with `BLAW__docket_execute_alert_creation`
- `BLAW__docket_preview_filing_request` with `BLAW__docket_execute_filing_request`
- `BLAW__docket_preview_track_creation` with `BLAW__docket_execute_track_creation`
- `BLAW__docket_preview_update_dockets` with `BLAW__docket_execute_update_dockets`

Adding the groups gives 2 + 4 + 2 + 1 + 8 = 17. The paired tools form the largest group, and each preview tool has an execute tool whose name ends the same way.

The verb after the prefix does not always match the group. Three of the four retrieval tools use `get`, while the fourth uses `download`. Both cost tools and the outcome prediction tool also use `get`, which makes six `get` tools in total. The two search tools use `search` and `visualize`, each of which occurs as the leading verb only once in the set.